An IT administrator at a logistics firm is building an internal dashboard and wants one call that tells her how a given organization is configured right now. In the Claude Compliance API, the endpoint for this is called "Get effective organization settings." It retrieves the effective settings for one organization, meaning the resolved values in force when the request is read. She sends a GET request and puts the organization's identifier into the path:

```
GET /v1/compliance/organizations/{organization_id}/settings
```

The `{organization_id}` segment is the only part of that path she fills in. The reply is a `SettingRetrieveResponse` object describing that single organization, so a dashboard covering several organizations would make the request once for each identifier.